**Q: I've been reading Anthropic's re:Invent 2025 long-horizon coding agent demo. What controls is the Canopy app supposed to have at the top of its backlog screen?**

The Canopy build plan (`prompts/canopy/BUILD_PLAN.md` in the archived GitHub repository anthropics/riv2025-long-horizon-coding-agent-demo) describes Canopy as a JIRA-like project management app and specifies a backlog view titled "Backlog". Its header holds a sprint planning button that opens sprint planning mode, a filter input for quick filtering by text, and a create-issue button that works inline or through a modal. There is also a group-by dropdown with four choices: None, Epic, Assignee and Priority. Bulk actions appear in the header when items are selected.